**SEP-3415: action-time authorization**

Action-time authorization is the rule in SEP-3415 that separates being told about something from being allowed to respond to it. SEP-3415 is the Model Context Protocol (MCP) Events extension proposal, created 2026-10-05. It states that receipt of an event does NOT constitute authorization to act. Whatever the agent does in response, calling a tool for example, passes through normal MCP authorization, and the arrival of the event grants no privilege.